A widget made by Claude on iPhone or iPad may lack a Lock Screen version or a control for running its main action from places such as Control Center. In that case, the user can ask Claude to add one. This guidance appeared in the December 21 update to the Claude changelog entry on Home Screen widgets, a beta feature of the Claude app first announced on December 14, 2026.